**`--beta <header>`: an override, not a requirement**

`--beta <header>` is a flag of `ant`, the Claude API's command-line tool, that replaces the default `anthropic-beta` header on a command. Its only purpose is overriding, for example to opt into a different schema version. Ordinary calls leave it out, because commands under the `beta:` prefix, which covers beta resources such as agents, sessions, deployments and environments, already send the appropriate header for their resource.

```bash
ant beta:agents retrieve --agent-id agent_01...
```

That command is complete as written, with no beta header supplied by hand.